**I run subagents in their own git worktrees. Could one of them rewrite a branch my main checkout uses, and can a worktree get removed while work is still running in it?**

Claude Code 2.1.326 addressed both. Subagents isolated in a worktree now refuse, in any repository, some git commands in Bash that can rewrite branches shared with your checkout. The restriction is on those subagents only, and sessions are not affected. For cleanup, the `ExitWorktree` tool was changed to refuse removing a worktree while a background subagent or a shell command may still be running in it. The exception is when Claude passes `discard_changes`, in which case that refusal doesn't apply.